**Q: We gave customers account identifiers for `aud_tenant`. If a Claude Managed Agents grant shows up without one, can I fall back to their default account?**

No, reject it. `aud_tenant` holds an identifier that you assign to each account, such as `acme-prod`, when customers can have several accounts. Once your authorization server uses it with workload authorization grants (beta JWTs identifying an agent in Claude Managed Agents), three rules apply:

1. Refuse any grant that doesn't include `aud_tenant`.
2. Confirm that the account it names belongs to the customer identified by `iss`, the customer's issuer URL.
3. Issue the access token for that account.

The second rule keeps one customer from getting a token by naming another customer's account.